**Turning my workspace API calls into a policy**

*My provisioning code for Claude Platform on AWS hits `/v1/organizations/workspaces` with a mix of POSTs and GETs, and I plan to add cleanup next. Which IAM action belongs to which call?*

Five actions in the `aws-external-anthropic` namespace cover these routes:

```text
POST /v1/organizations/workspaces               CreateWorkspace
GET  /v1/organizations/workspaces               ListWorkspaces
GET  /v1/organizations/workspaces/{id}          GetWorkspace
POST /v1/organizations/workspaces/{id}          UpdateWorkspace
POST /v1/organizations/workspaces/{id}/archive  ArchiveWorkspace
```

Plan the cleanup step around `ArchiveWorkspace`, because workspaces support only archive and have no hard delete. Give `ListWorkspaces` a statement with `Resource: "*"`, as it is account-scoped.